`client.beta.organization.users.list({ limit: 10 })`, placed under `for await`, yields members across all pages in the TypeScript SDK for the Claude Admin API.

```typescript
for await (const user of client.beta.organization.users.list({ limit: 10 })) {
  // ...
}
```

Sub-resources under `client.beta.organization` use camelCase: `apiKeys` for API keys, `rateLimits` for rate limits, `serviceAccounts` for service accounts, and `externalKeys` for customer-managed encryption key (CMEK) external keys.